**Why about 100 MB crosses the SSH connection to a Linux host**

A transfer of roughly 100 MB plus 3 MB over SSH is expected when a Linux host is set up for a remote session by Claude Desktop on third-party (3P), if the app came from the offline installer. Another user account on the same host gets its own transfer, and so does each new Claude Desktop version. The larger file is the Claude Code engine, and the smaller one is the remote server.